**Which HTTP library do custom clients come from in Python SDK v1.0?**

Hand-built HTTP clients, timeouts, and transports passed to the Anthropic Python SDK had a new origin from August 20, 2026, when v1.0 replaced `httpx` with a maintained fork that keeps API compatibility. Code using the `DefaultHttpxClient` helpers could stay as it was. Custom `http_client`, `Timeout`, and transport objects had to come from the fork, which is named `httpx2`. Where a tracing or mocking library patches `httpx`, one startup line was needed as well:

```python
httpx2.alias_httpx()
```